**Deciding what an employee may do**

Omar works on the token service behind a document product's Model Context Protocol (MCP) server. His prototype gives identical permissions to everyone who arrives through a customer's corporate login, and he is about to ask that customer for a spreadsheet of who should get what.

The MCP Enterprise-Managed Authorization extension already delivers information for this decision. The enterprise identity provider (IdP) issues an ID-JAG (Identity Assertion JWT Authorization Grant), which the MCP client presents to the MCP Authorization Server. ID-JAG tokens carry claims, including scope and resource information, that the server uses to determine who the employee is and what the employee can access.

Omar's job is to map those IdP claims to his product's permissions. He defines the authorization logic of his MCP Authorization Server on the basis of the claims in each validated ID-JAG.